**Which claims belong in an Anthropic federation rule for a Google service account: the email address, the numeric ID, or both?**

Both. When a Google Cloud workload uses Workload Identity Federation to reach the Claude API, set `claims.email` alongside `claims.sub`, so a token passes only if the stable numeric ID and the readable address each match:

```json
"claims": {
  "sub": "104892101234567890123",
  "email": "inference-worker@my-project.iam.gserviceaccount.com"
}
```

Google never reuses the `sub` ID, so it protects the rule if the account is deleted and a new one is later created under the same email. Because the rule checks `email`, the token must carry that claim. Request it from the metadata server with `format=full`; a missing `email` claim is the most common Google Cloud-side cause of a failed exchange.